**Q: New here. I assumed the "Reviewer" in Claude Science sends my analysis to a human expert or checks my plan before anything runs. Is that right?**

No on both counts. The Reviewer is a Claude Science feature that has Claude check its own work, so the reviewing is done by Claude. It also comes after execution: you use it once Claude has run code with Claude Science, the research toolset you turn on in Claude. In a chat, you start it from the chat's activity panel. Since Claude can make mistakes, you should still check results before relying on them in research, publication, or decisions.